Leaning toward a PURSUE recommendation even when a target's valuation multiple is at the top of the range requires two things together, according to one sample prior-deal lesson: management retention has to be locked by contract, and channel overlap has to be provable during diligence. Meeting only one of them does not trigger it. This guidance comes from a made-up closed acquisition, Tessaro Controls, where cross-sell reached 140% of plan in the first year. It appears in `tessaro.md`, a seed memory entry for the Deal Desk M&A research workshop in the anthropics/cwc-workshops repository.